**Can I cap the CPUs, memory and run time of an nf-core job? I believe there are flags for that.**

There are. The nextflow-development skill, part of the bio-research plugin in Anthropic's knowledge-work-plugins repository, shows three flags for resource limits on an nf-core run: `--max_cpus`, `--max_memory` and `--max_time`. It presents them as something to use if needed, separate from its standard `nextflow run` command. Its example sets limits of 8 CPUs, 32 GB of memory and 24 hours, with the memory and time values in single quotes and a dot between number and unit:

```bash
--max_cpus 8 --max_memory '32.GB' --max_time '24.h'
```